**What an Agent Skill should contain**

An Agent Skill should focus on what the agent wouldn't know without it. That covers project-specific conventions, domain-specific procedures, non-obvious edge cases, and the particular tools or APIs to use. General knowledge can be left out: a skill has no need to explain what a PDF is, how HTTP works or what a database migration does.